**Q: My understanding was that the API can only attach a Claude Tag Bundle, and its contents are off limits to scripts. We need to add a repo and block a domain. Stuck?**

You're not stuck. A Claude Tag Bundle is a named set of access to your tools for Claude in Slack, and the Claude Tag API does more than attach one to a channel or workspace. It also changes what's in the Bundle:

- its instructions
- its GitHub repositories
- the plugins it loads
- its service credentials
- the domains it allows or blocks

Your repo change and your domain block both fall within that list. The API is a beta for Claude Enterprise organizations only, and changes require an Enterprise Admin API key with `write:claude_tag` in addition to `read:claude_tag`.